**Q: My reading is that `[settled]`, `[verify]` and `[verify-pinpoint]` in use-case-triage are only for what the model recalls itself, and a citation I paste in gets a different label. Correct?**

Correct. In Anthropic's ai-governance-legal plugin (claude-for-legal repository), the use-case-triage skill applies those three tiers to model-knowledge citations. Citations from other sources keep their own tags:

- `[registry]` when drawn from the practice profile's use case registry
- `[Westlaw]`, `[EUR-Lex]`, `[regulator site]`, or the MCP tool name when retrieved from a connected legal research tool
- `[web search — verify]` for web-search citations
- `[user provided]` for citations the user supplied

A citation you paste in is therefore tagged `[user provided]`. Claude is told never to strip or collapse these tags.